After an upgrade, a Model Context Protocol (MCP) client may expose an issuer misconfiguration that had gone unnoticed until then. One possible cause is that the earlier version skipped a check on the authorization server's metadata document and the newer version enforces it. That check is the metadata validation in RFC 8414 Section 3.3, an existing RFC MUST that SEP-2468 (created 2026-03-25) restates alongside its `iss` issuer parameter rules. Validated metadata matters here because it supplies the expected issuer that `iss` is compared against.